Not every dataset on Synapse is open to every researcher: part of the data is public, and the rest can be accessed only after Synapse's governance team approves. Each project defines its own access controls. Those same controls apply when a person searches or retrieves data and metadata through Claude, because they govern data access in the Synapse.org connector from Sage Bionetworks.